**Can someone give me the start-to-finish checklist for running Claude Managed Agents tools on my own infrastructure?**

A self-hosted sandbox takes four steps.

1. Create an environment with `config: {type: "self_hosted"}`. You get back an ID of the form `env_...`.
2. Generate an environment key in the Console, on the environment's page, and supply it as `ANTHROPIC_ENVIRONMENT_KEY`.
3. Run a worker, the process that polls Anthropic's work queue and executes tools. Use either the SDK's `EnvironmentWorker.run()` or the CLI's `ant beta:worker poll`.
4. Point your sessions at the environment with `environment_id=env_...`.

The last step holds no surprises if you've used cloud environments: a session references a self-hosted environment in exactly the same way.